**A dashboard that breaks on a value it has never seen**

Felix built an internal dashboard of Claude API usage with a hard-coded list of models and direct lookups such as `result["output_tokens"]`. He worries that one unexpected value would take the whole page down. The worry is sound: field names and available options in Anthropic's Usage & Cost Admin API may evolve as the API matures, so production code should always handle unknown values gracefully. In Python, he reads fields with `.get()` and a default, as the Claude Cookbook's examples do, and he accepts names that aren't on his list instead of raising an error.

```python
totals = {}
for bucket in response.get("data", []):
    for result in bucket["results"]:
        model = result.get("model") or "unknown"
        totals[model] = totals.get(model, 0) + result.get("output_tokens", 0)
```

`response` is parsed JSON from `usage_report/messages`, grouped by model. The official API documentation has the latest field definitions.